To read a list of plugin marketplaces into a Terraform configuration, use the Anthropic Terraform provider, which manages an Anthropic organization and Claude Managed Agents resources as code. The results arrive as a list of objects in a read-only attribute named `items`. The data source that does this is `anthropic_beta_plugin_marketplaces`. The provider is in public beta, and it should be installed from `anthropics/anthropic`, its only official source address, because a provider installed from any other address could read your Anthropic credentials.